Olga never configured anything about messages between her sessions, yet some arrive at once and others wait for her sign-off. She suspects a bug.

It is Claude Code's default for cross-session messaging. When no `crossSessionInbound` value applies (the setting that fixes `accept`, `hold` or `refuse` for incoming messages), Claude Code decides per message from the permission modes of the sending and receiving sessions. There are exceptions, such as messages refused in some Agent SDK apps.

Sessions fall into two classes: those that bypass permission prompts, and all others. Auto, `acceptEdits` and `dontAsk` count as prompting. Plan mode counts as bypassing in interactive terminal sessions that have bypass permissions available. Olga's planning terminal had bypass permissions available, so it was in the bypassing class and held messages from her `acceptEdits` session for approval.